Upgrade in place, or replace? For an MCP tunnel in Claude Enterprise, replacement is required when the install uses the research preview's Docker Compose file or a Helm chart at version 2 or older. A separate alpha-release upgrade exists for installs on a `3.0.0-alpha` chart. Everything already at release 3.0.0 or later follows the regular procedure, called upgrading to a new release, and that includes a tunnel that began on alpha and was upgraded since.